Since Claude Haiku 5.5 chooses for itself when to think, a developer building a routing step may ask what control is left over that thinking. Depth can still be steered. The model's adaptive thinking responds to one request setting, which defaults to `medium` on the Claude API for `claude-haiku-5-5`. That setting is the `effort` parameter, and changing it is how a developer adjusts the depth of thinking in Claude Haiku 5.5.